Writing and reviewing documents that face a health authority is one of four jobs for which customers use a particular Claude Marketplace plugin, according to its listing on claude.com. The other three are building regulatory strategies, understanding clinical expectations and keeping watch on competitive intelligence. The plugin whose listing reports these customer uses is Rhizome AI, described there as an "AI Regulatory Coworker".